**What "identity provider" means in Claude centralized management**

An identity provider, in Claude centralized management, is one single sign-on (SSO) application in a company's identity service, together with its SCIM provisioning if directory sync is used. An enterprise application in Microsoft Entra ID or an app integration in Okta are examples. Two SSO applications are two identity providers, even inside the same tenant. Each identity provider has at most one directory, meaning the users and groups it syncs through SCIM. Connecting more than one is a beta feature for enrolled parent organizations on Enterprise plans and Claude Platform.